# Product spec: the "Disconnect Claude billing" button

**Background.** Our app links customers through Claude Platform OAuth, a Beta Service that might not be suitable for production use. A *connection* (an `ocon_` ID) lets us bill a customer's Claude organization. A *user profile* (a `uprof_` ID) represents the customer in our own organization.

**What the button sends.** The back end calls `https://auth.claude.com/v1/oauth/revoke` with client authentication and `user_profile_id`. We chose that parameter because one request ends all of our app's connections on the profile. Support's internal tool uses `connection_id` instead, which ends a single connection. That ID comes from the authorization code exchange, the only token response that includes it.

**Interpreting the response.** The endpoint answers HTTP 200 and lists what ended in `revoked_connection_ids`.

| Body | What we do |
| --- | --- |
| `{"revoked_connection_ids": ["ocon_01HV9Z"]}` | Mark each listed connection as ended. |
| `{"revoked_connection_ids": []}` | Log the ID we sent and compare it with our records. |

The interface must not state a reason for an empty list, since the response gives none. It looks the same when the token or ID is unknown, when it belongs to a different app, when the connection is already over (after a double click, for example), and when a request ended a token but no connection.

**After disconnecting.** The connection's tokens stop working. Queued jobs that bill this customer will be refused by the Claude API with `user_profile_billing_not_authorized`, so we cancel them.

**Legacy customers.** For a connection approved with the deprecated `org:billing_attribution` scope, an access token might go on working until it expires. We delete our stored copy at disconnect time and don't count on the API to refuse it immediately.